`--git-host-rewrite` and `--git-ssh-rewrite` are URL rewrite flags of the Claude Code self-hosted runner, the process that runs cloud sessions inside your network (public beta, Team and Enterprise plans). Both flags do nothing for a repository that the Anthropic git proxy serves. The proxy, turned on with `--use-anthropic-git-proxy`, sends the runner's clone and the session's fetches and pushes through Anthropic, and the rewrite settings have no effect on such a repository.